Clues from a crossword puzzle generator used to fit comfortably in the output limit that its developer had set. After the developer let Claude reason through the wordplay first, that same limit no longer left enough room for the finished clues. The developer had assumed that reasoning came with its own separate allowance.

On the Claude API, thinking (the reasoning Claude generates during a turn) has no separate allowance. Thinking tokens are a subset of the `max_tokens` parameter, so reasoning and the visible reply share one budget. If `max_tokens` is 4,000 and Claude thinks for 3,000 tokens, 1,000 remain for the clues.

The developer should size `max_tokens` for reasoning plus answer. Two other calculations need the same correction: thinking tokens count toward rate limits, and they count toward the context window limit together with every other input and output token.